**The three-step output download**

The download procedure for an agent's files on a self-hosted Claude Managed Agents server (Files API in preview) begins after the agent's turn ends:

1. Wait for the outputs to sync.
2. Check for errors.
3. List the files and download them.

The steps exist for two reasons. A session can go idle before the server has stored its outputs, which are the files the agent writes under `/mnt/session/outputs`. Also, deleting a session deletes those outputs.